If a SaaS vendor also serves a customer's competitors, training on that customer's data could leak competitive intelligence into outputs the competitors see, so Claude looks for a competitive isolation commitment. A promise to train only on "anonymized" data is weak when the word is undefined, so Claude also asks about reversibility and whether a named standard such as GDPR Recital 26 or HIPAA Safe Harbor is met. Both inquiries are steps that Anthropic's saas-msa-review skill, in the claude-for-legal commercial-legal plugin, sets for reviewing AI/ML data rights.